**Q: Morningstar plugin for Claude: how many skills, and what are they called?**

Five. The Morningstar plugin, which supports financial analysis with Morningstar's proprietary data and research through the Morningstar MCP server, includes these skills:

- `datapoint-finder` finds official Morningstar datapoint names.
- `fund-comparison` compares exactly 2 funds or ETFs (exchange-traded funds).
- `fund-screener` screens funds or ETFs by Morningstar category, ratings, fees, assets, returns or risk.
- `fund-summarizer` summarizes a fund or ETF with Morningstar ratings, returns, risk, holdings, fees and caveats.
- `medalist-rating-analyzer` analyzes a fund's Morningstar Medalist Rating using live Morningstar MCP data.